I believe the Tres Finance ERP skill pulls some lookup data about assets, wallets and accounts before it starts creating rules. Is that so, and what's the query?

That's right. Before calling the `upsertRule` mutation for each rule, the tres-erp-rule-suggestions skill in the TRES Finance plugin for Claude Code fetches what it calls enrichment data through the tres-finance MCP server. The GraphQL query returns asset class names, wallets and all accounts:

```graphql
query {
  erp(limit: 1) {
    results {
      assetClassNames { id name symbol isVerified assetClassId }
      wallets { id address name parentPlatform }
      allAccounts { name value type }
    }
  }
}
```

After that, Claude runs `mutation { upsertRule(rule: $ruleInput) { status } }` once per rule.